# Briefing for M&A counsel: after the corporate-legal setup interview

**Subject.** This briefing covers what an M&A user of Anthropic's claude-for-legal corporate-legal plugin sees once the cold-start-interview skill has written the practice profile, the config file of house settings.

**The capability offer.** The skill instructs Claude to offer a specific list of the plugin's tasks, so that a new user learns both where to start and what is possible. A user who already named a concrete first task in the interview does not get this step.

**Deal commands on that list.** `/corporate-legal:diligence-issue-extraction` takes a VDR (virtual data room) folder and categorizes findings by house materiality thresholds. `/corporate-legal:material-contract-schedule` uses diligence findings to build the disclosure schedule in the format of the purchase agreement. `/corporate-legal:closing-checklist` reports the outstanding conditions, documents, consents and filings with the critical path, and it is the suggested first command when a deal is active. For a deal that has just closed, `/corporate-legal:integration-management` supplies a phased workplan, consent tracking and contract assignment at scale. The list also includes `/corporate-legal:written-consent`, which looks for precedent in the consents repository and drafts a board or committee consent in house format.

**The closing summary.** Active modules are listed, and thin or ambiguous answers are flagged for another look. When M&A is active but no seed documents were supplied, the user is asked to send a request list and a prior issues memo. The summary names five available M&A skills: diligence extraction, deal team summaries, material contracts schedule, closing checklist and post-closing integration. For an incoming deal it recommends `/corporate-legal:cold-start-interview --new-deal`, which layers deal-specific context over the house approach.

**Likely revisions.** According to the skill, the parts most often adjusted after first setup are the M&A materiality thresholds, the disclosure schedule format and issues memo template, and the entity tracker cadence.